Generating a context for every chunk of a corpus takes one Claude API call per chunk, so ingestion speed has to be weighed against the API rate limit. More concurrent threads shorten the job, while fewer threads lessen the risk of hitting that limit. In the Python code of the Claude Cookbook's contextual retrieval guide, published September 13, 2024, the setting that controls this trade-off is the `parallel_threads` argument of `ContextualVectorDB.load_data`, which the example run set to 5:

```python
contextual_db = ContextualVectorDB("my_contextual_db")
contextual_db.load_data(transformed_dataset, parallel_threads=5)
```